**`hold_key`, `key` and `type` can execute commands**

`hold_key`, `key` and `type` send keyboard input in the beta computer toolset of the Claude Python and TypeScript SDKs. If a terminal, a run dialog or a launcher has keyboard focus, they run whatever Claude types, and a click can start a program as well. Keep those three kinds of application off the desktop unless the task needs one. Where it does, ask a person before keyboard input and before clicks, and isolate the desktop so that a command reaches no further than the task needs.